**Q: We copy our plugins into the org-plugins folder for Claude Desktop, but everyone still has to click install. Can I push one out so people just have it?**

Yes. In Claude Desktop on 3P, `org-plugins/` is the system-wide directory that Claude Desktop loads organization plugins from, and each plugin there has a manifest at `.claude-plugin/plugin.json`. Add the `installationPreference` field to that manifest to have the plugin install automatically for every user. Both `"auto_install"` and `"required"` do this:

```json
{
  "name": "code-reviewer",
  "version": "1.0.0",
  "description": "Internal code review assistant",
  "installationPreference": "auto_install"
}
```

The setting lives in each plugin's own manifest, so you choose it plugin by plugin. Claude Desktop picks up the edit at the next sync, which happens at launch or when a session starts.